Daniel has inherited a travel booking assistant from a colleague who left the company. Reading through it, he finds that the assistant sends sped-up requests to Claude Opus 4.6, and he wants to know whether he can leave them as they are.

He cannot plan on that. Those requests use fast mode, the option that runs a Claude model faster than its normal speed. Anthropic's changelog of May 28, 2026 said that fast mode for Claude Opus 4.6 was deprecated and that users need to move those requests to another model. It named two destinations: Claude Opus 4.8 or Claude Opus 4.7.

Daniel's job is to find each fast mode request aimed at Opus 4.6 and point it at one of the two. If he chooses Opus 4.8, its fast mode was at that date a research preview, only on the Claude API.